**Turning on Run directly on this PC**

**Run directly on this PC** lets Claude Science code use a Windows PC's GPU and installed software instead of running in the virtual machine. In a Claude desktop app chat that uses the PC, select **Compute**, select the PC, and turn the switch on. It covers every Claude Science chat on that PC. The cost is protection: malicious code could reach your files, and code can permanently delete files in folders you add. It needs app version 19.28495 or later (Arm version 19.39161 on Arm PCs), Windows 11 24H2 or later with the November 2026 update, and an Owner's permission on Team and Enterprise plans.